**Can I watch Claude's edits to my Mintlify docs render as it makes them?**

Yes, through a live editing session in the Mintlify plugin for Claude. Begin with this prompt:

```
check out my Mintlify project
```

Claude then authenticates and opens a preview, and you can watch the changes render there in real time while the work proceeds. The plugin's marketplace listing gives this phrase specifically as the way to start live editing; for other Mintlify tasks, you simply describe what you want and the plugin's skill activates on its own.